**Q: Once the 30-day follow-up is over, nothing new counts as an adverse event in a protocol from Anthropic's clinical-trial-protocol skill, correct?**

That is mistaken. The clinical-trial-protocol skill in the anthropics/healthcare repository has a provision for late-onset events, meaning events that occur after the 30-day follow-up. Such an event is still reported as an adverse event (AE) if the participant contacts the site with it and it is potentially related to the study intervention.

The 30-day figure comes from the skill's rule for drugs, where AE collection ends 30 days after the last dose. For devices, the skill says collection may run longer, such as 90 days, 6 months or through the final visit. Its drafts are preliminary protocols and not regulatory advice.